**Productised retrieval tools**

Productised is a Claude marketplace plugin whose tool list contains several retrieval tools, each starting with `get_`. They include `get_analytics`, `get_hot_leads`, `get_form_questions`, `get_credits` and `get_domain_status`. The first two echo the wording of the plugin's listing, which says users can track analytics and surface their hottest leads from a Claude conversation.